**`ttlMs` and `cacheScope` on `skills/list` results**

`ttlMs` and `cacheScope` are the list-caching attributes of the Model Context Protocol (MCP), defined for `tools/list` and `resources/list` in SEP-2549. According to SEP-2640, the Skills Extension proposal created on 2026-04-23 (Final, historical record), the result of `skills/list`, which enumerates a server's skills, carries them too in protocol versions 2026-07-28 and later, with the same semantics. They give a freshness hint for the listing and a cache-scope marker. Neither is an integrity property: the extension's integrity and verification rules govern skill content however fresh a cached listing is.